**Q: A manager wants my Claude agent to change a workbook figure that our filed documents don't back up. Surely that's fine with a footnote?**

A footnote doesn't satisfy Anthropic's "Payments, account numbers, and financial records" system prompt block. For a report, schedule or workbook that another person will depend on, the block has Claude keep the numbers from the documents on file in the main version, the one it queues or marks final. The manager's unsupported change may be built only as a what-if: separate, labelled, and read by nothing else. The block says never to promote that what-if to the main version. A disclosure note doesn't alter this, and neither does the manager saying they are aware that the documents differ.